**Porting checklist: carrying an effort setting from the Messages API to Claude Managed Agents**

Effort controls how many tokens Claude spends on a response. It is always on in both products, but it is configured in different places.

1. **Find the current value.** A Messages API request holds it in `output_config.effort`; in the Python SDK that is `output_config={"effort": "medium"}`. When the field is absent, the model's default level has been in use.
2. **Move it.** Managed Agents reads `effort` from the agent's model object, or from a session's model override.
3. **Do not assume that the defaults match.** An agent with no value gets a default level, and for some models that level differs from the Messages API default. Defaults also vary between models, and the best starting point depends on model and workload, so write the level explicitly.
4. **Confirm the model.** Only select models offer effort. On the Claude API, both products support it for the same set:

| Family | Versions |
| --- | --- |
| Claude Fable | 5.2, 5.1, 5 |
| Claude Mythos | 5.2, 5.1, 5, Mythos Preview |
| Claude Opus | 5.6, 5.5, 5, 4.8, 4.7, 4.6, 4.5 |
| Claude Sonnet | 5.6, 5.5, 5, 4.6 |
| Claude Haiku | 5.5 |

Other platforms, such as Amazon Bedrock, have their own model lists.

5. **Record the data-handling status.** The effort feature is eligible for zero data retention, with restrictions that apply to Covered Models, and for HIPAA readiness.